# Troubleshooting: a Claude Code rule loads at the wrong time, or never

Rules are markdown instruction files in `.claude/rules/`. A rule with a `paths` field in its YAML frontmatter is path-scoped and should load only for matching files. Check these causes when that isn't what you see.

**Claude hasn't touched a matching file yet.** The triggers are the Read, Write, and Edit tools, plus Bash commands that count as a read, such as `cat` or `head` run on one file. Until one of these happens on a match, the rule stays out of context.

**The file is in a sibling git worktree.** To have path-scoped rules load for those files, launch Claude Code inside that worktree, or move the running session there with `/cd`.

**One pattern contains a stray `[`.** Globs read `[` as the opening of a bracket expression like `[abc]`. A pattern such as `photos [2024/**` can't be read that way, so it is invalid and matches nothing, although the rule's remaining patterns still work. Escape the bracket inside single quotes: `'photos \[2024/**'`.

**The rule is a symlink to a network location.** Claude Code won't follow a `.claude/rules/` or `CLAUDE.md` link to a UNC share like `\\server\share` or to a path under `/net` or `/Network`, since the lookup can contact the named host. Links to `\\wsl$` paths aren't treated as network paths.

**The rule loads regardless of which files Claude opens.** This opposite symptom points to broken YAML. When the text between the `---` markers fails to parse, Claude Code discards the frontmatter and treats the rule as having no `paths`. Run this to see the parse error:

```bash
claude --debug
```